# Two engineers compare Claude API stream handling in Rust and Go

Mira maintains a Rust proxy that streams responses from the Claude API. Tom maintains a Go worker that does the same. They compared notes after Mira's status checks failed to fire on a stream error.

Mira had assumed that her `CallError::Api(error)` arms would see every failure. Tom pointed out that the Anthropic Rust SDK uses two types. A failed call returns a `CallError`, and a stream that fails after it starts returns a `StreamError`. Both are in the `anthropic` crate's root, unlike `ErrorCode`, which is in `anthropic::error`. She added a second match:

```rust
match err {
    StreamError::Event(error) => { /* inspect error.error_type() */ }
    StreamError::Timeout(error) => { /* the SDK stopped waiting */ }
    StreamError::Connection(error) => { /* connection failure */ }
    _ => {}
}
```

The last two named arms mirror `CallError::Timeout(error)` and `CallError::Connection(error)`. In either match, the first arm that fits wins, so narrower patterns go on top.

Mira then asked why the event could not be sorted by status. Tom explained that an error event in a stream has the stream's own 200 as its HTTP status, or no status. It therefore never matches a status check or an error code's class in any of the SDKs. The error's type is what distinguishes one event from another.

He showed the Go version, which needs only `*anthropic.Error`:

```go
var apierr *anthropic.Error
if errors.As(stream.Err(), &apierr) {
	fmt.Println(apierr.Type()) // error event in the stream
} else if err := stream.Err(); err != nil {
	fmt.Println(err) // network failure
}
```

In Go, any other error that is not `nil` means a connection failure, a client timeout or a connection that dropped in mid-stream. Rust gives timeouts and connection failures separate variants.